**PHP developer here, and every Files example I find is Python**

*What are the equivalents in Anthropic's PHP SDK, and is there a version I should care about?*

Use `$client->files` for regular Files API work, since that is the stable namespace. Files features that are in beta live under `$client->beta->files`, whose classes are in `Anthropic\Beta`, and you pass the feature's beta name in `betas`.

The version to know is 0.45.0. From that release on, `$client->beta->files` no longer sends the old `files-api-2025-04-14` header and returns the same shapes as the stable namespace, under `Beta`-prefixed type names. In releases before 0.45.0, it sends that header even when you pass no betas, and its types match the older beta response shapes.